An intern has wired up a "raise a flag" button for a fitness class app built with the Zoom Video SDK on Windows. The app fires its first custom message as early as it can, and the instructor's machine never gets it.

Custom messages travel over the SDK's command channel. The Windows command channel example in the partner-built Zoom plugin, from Anthropic's knowledge-work-plugins repository, lists this symptom as "Commands Not Received" and gives the cause as the channel not being connected.

The fix is to wait until the SDK reports a successful connection. The app's delegate, a class derived from `IZoomVideoSDKDelegate` that receives SDK callbacks, gets `onCommandChannelConnectResult(bool isSuccess)`. Sending should start only after it fires with `true`:

```cpp
void onCommandChannelConnectResult(bool isSuccess) override {
    if (isSuccess) {
        // Now safe to send commands
    }
}
```

Commands are also not persisted, so a participant who joins late won't receive earlier ones.